**Feeding an internal cost dashboard without copying numbers**

Every Monday, a developer in a state's central IT office copies usage figures for nine Claude for Government organizations into a dashboard by hand. She wants a scheduled script to fetch them instead.

Tenant usage keys fit this job. Release 2026.12.16.1 added them in beta. With a tenant usage key, a script can read usage and estimated cost across the organizations in a tenant through the Analytics API. The figures come either as one total or by organization, so her dashboard can show a statewide number next to a row for each agency.

The keys depend on the **Tenant usage keys** setting, which was introduced with them and is off by default. The setting has to be turned on before her script can use such a key. Her dashboard should label the cost figures as estimates.